A hostname that doesn't exist and an address that isn't publicly routable produce the same message, `invalid address`, when span delivery to an Anthropic OpenTelemetry destination fails. Other example messages include `timeout`, `connection failure`, `temporary DNS failure` and `TLS failure`, plus two that carry a status code, `HTTP error (status 503)` and `redirect (status 301)`. Terraform users read the message from `delivery_health.traces.last_error` on the Anthropic provider's `anthropic_beta_telemetry_destination` data source.